An application that pauses after the Claude API's beta threshold compaction and puts recent turns back has a further step on Claude models with preserved thinking, because those turns cannot retain their thinking. One choice is to remove the thinking manually before reinserting. The other is to leave the removal to the API, which is done with `prefix_mismatch_behavior: "drop_block"`.